`permissions.defaultMode`, placed in Claude Code managed settings, picks the permission mode in which developers' terminal sessions begin, taking the place of the built-in starting permission mode. A companion key, `permissions.disableAutoMode`, removes auto mode. Managed settings are the organization policy that administrators deliver from the Claude admin console, an MDM system, or a file on disk. The VS Code extension has its own conditions for when it reads a `defaultMode` value.